The training lead at an advertising agency wants to learn how staff customize Claude so she can write a starter template, and so far she has been asking colleagues to paste their settings into a shared document. Since the agency is a Claude Enterprise organization, a developer can read that text through the Compliance API. On October 15, 2026, it began returning, in beta for Claude Enterprise organizations, what each member saved as **Instructions for Claude** in claude.ai and as **Global instructions** in Cowork:

```
GET /v1/compliance/organizations/{org_uuid}/user_preferences
```

The call uses the existing Compliance Access Key with the `read:compliance_user_data` scope. An empty result can mislead: from January 5, 2027, the endpoint withheld instructions for some members who were part of a domain claim or started moving their personal account's data into an organization. Those members appear to have no instructions.